Tomás supports developers at a logistics company that runs Claude Desktop through Amazon Bedrock. An engineer asks him how to have Claude work on code that sits on a shared build server, and forwards the general instructions she found for adding a remote host.

What she wants is an SSH session, in which Claude Code runs on a remote machine while she works in Claude Desktop on her computer. The detail that matters is how the company runs Desktop. When an organization runs Claude Desktop on a third-party provider, and Amazon Bedrock is one example, SSH sessions are set up by following the separate third-party SSH guide. Tomás tells her to set aside the standard walkthrough, and he points the team to the third-party SSH guide for the setup.